**Briefing: Courtroom5 in the Claude Marketplace**

Courtroom5 is a plugin listed in the Claude marketplace on claude.com, where it can be added to Claude. Its stated purpose is civil legal guidance for self-represented litigants, meaning people who are party to a civil case and handle it without a lawyer.

**The audience.** The marketplace listing sizes that group with a figure. It says Courtroom5 provides legal guidance to the 80% of civil litigants who appear in court without an attorney. The percentage is the listing's own claim.

**The situations it names.** According to the listing, Courtroom5 is built for self-represented people in these groups:

- homeowners facing foreclosure
- employees fired in retaliation
- defendants in debt collection lawsuits
- others priced out of legal representation

The first three entries describe particular disputes. The fourth is defined by cost instead of by case type, so the intended users extend beyond foreclosure, retaliation and debt collection matters.

**What it contains.** The plugin supplies three tools, named `case_intake_assessment`, `deadline_calculator` and `next_step_guidance`. All three are described as jurisdiction-aware, which means they take account of the jurisdiction that a matter falls under. Together they cover serious civil matters across all 50 US states.